**`UserMessage.uuid` as a restore point in the Python Claude Agent SDK**

The `uuid` of a `UserMessage` that starts a turn identifies a file checkpoint, a state the agent's tracked files can be rewound to. To capture one, send the query inside a `ClaudeSDKClient` context, iterate `client.receive_response()`, and keep the first UUID:

```python
checkpoint_id = None

async with ClaudeSDKClient(options) as client:
    await client.query("Add doc comments to utils.py")
    async for message in client.receive_response():
        if isinstance(message, UserMessage) and message.uuid and not checkpoint_id:
            checkpoint_id = message.uuid
```

The `options` object must set `enable_file_checkpointing=True` and `extra_args={"replay-user-messages": None}`; without the latter, UUIDs are missing.